A new board member at a pantry network asks why staff seem stretched when donations are steady. The problems that Montgomery County Food Bank in Texas described in its Claude customer case study show where such hours can go. There, 96% of donations go directly to programs, leaving little room for anything that isn't food, yet non-food tasks kept stacking up. About 25% of the pounds entering the warehouse were non-nutritious, including paper goods, bicycles and pool floats, and staff and volunteers spent hours sorting them. Drivers and operations personnel serving 96 partner agencies built up overtime because the food bank accepted every requested delivery time. Donor, email and volunteer records sat in separate platforms with gaps between them. President and CEO Scott Burns said, "Our default was to sort everything."